`anthropic-version` is a request header accepted by the Claude API's List Workspace Members endpoint. Its value is a string, and for this endpoint the header is optional. A curl request that lists the members of a Workspace can include it as follows:

```bash
curl https://api.anthropic.com/v1/organizations/workspaces/$WORKSPACE_ID/members \
    -H 'anthropic-version: 2026-10-21' \
    -H "Authorization: Bearer $ANTHROPIC_API_KEY"
```

In this call the header is set to `2026-10-21`.